Someone overwrote a bakery's logo image in Google Drive, and the owner wants last month's version back and kept. The Google Drive API v3 stores a file's versions as revisions, and the google-drive-api skill in Anthropic's claude-tag-plugins repository explains what can be done with them.

`GET /files/{fileId}/revisions` lists them. Adding `?alt=media` to a single revision downloads its content, which works for binary files only, such as the logo image:

```
GET /files/{fileId}/revisions/{revisionId}?alt=media
```

To pin that version, the owner sends `PATCH` to `/files/{fileId}/revisions/{revisionId}` with `{"keepForever": true}`. The same `PATCH` with `{"published": true}` publishes a revision, an option for Workspace files. `DELETE` on that path removes a non-head revision, so it is for older versions rather than the file's current one.